**I assumed the server creates its own tables on first boot. If so, why would self-hosted Claude Managed Agents never come up on my Compose stack?**

The server doesn't create them. In the Docker Compose stack, a separate one-time container named `migrate` creates the database tables, and it must exit with status `0` before the server starts. If `migrate` hasn't finished successfully, the server doesn't start, which looks like a server that never comes up.

Check that container's output:

```bash
docker compose logs migrate
```

Run it in the terminal you keep for `docker compose` commands. An exited `migrate` container is normal, since it is meant to do its work once and stop. What you need to confirm is that its exit status was `0`.